**`@anthropic-ai/sandbox-runtime` and the Claude Code sandbox**

`@anthropic-ai/sandbox-runtime` is a package that the Claude Code sandbox looks for. Claude Code 2.1.345 (December 10, 2026) changed the sandbox to look for it on your PATH. The change came with a warning about Java: if Java tools lose the network, reinstall the package using this option:

```
--prefix ~/.npm-global
```